**Q: I maintain one Ubuntu machine and one Arch machine. Can I get rust-analyzer for Claude Code's rust-analyzer-lsp plugin from each distro's package manager?**

Yes, both are covered. The README of rust-analyzer-lsp, the Rust language server plugin for Claude Code in Anthropic's anthropics/claude-plugins-official repository, lists the Linux package manager as one way to install rust-analyzer. Ubuntu and Debian use `apt`, and Arch Linux uses `pacman`:

```bash
# Ubuntu/Debian
sudo apt install rust-analyzer

# Arch Linux
sudo pacman -S rust-analyzer
```

The package is called `rust-analyzer` in both cases, and both commands run with `sudo`. The README's recommended method remains rustup, with `rustup component add rust-analyzer`.